A developer on a subscriptions team has a billing service key in an environment variable and wants Claude in Slack to query invoices with it, set up from his provisioning script.

The Claude Tag API (beta, Claude Enterprise plan) adds a credential to a bundle with a POST carrying `display_name`, `allowed_hosts` and `auth`. `BUNDLE_ID` is the bundle's `id`:

```bash
curl -X POST \
  "https://api.anthropic.com/v1/organizations/claude_tag/bundles/$BUNDLE_ID/credentials" \
  -H "content-type: application/json" \
  -H "x-api-key: $ANTHROPIC_API_KEY" \
  -H "anthropic-version: 2026-10-21" \
  -H "anthropic-beta: experimental-claude-tag-2026-10-21" \
  -d @- <<EOF
{
  "display_name": "Billing API",
  "allowed_hosts": ["billing.example.com"],
  "auth": {
    "type": "bearer",
    "headers": [
      {"name": "Authorization", "value": "Bearer $BILLING_API_KEY"}
    ]
  }
}
EOF
```

Agent Proxy adds the header to Claude's requests to the listed host, so Claude never sees the key. Anyone who can work with Claude where the bundle applies can have Claude use it, so the key should grant only what Claude needs.